**CLAUDE_CODE_ENABLE_TELEMETRY**

`CLAUDE_CODE_ENABLE_TELEMETRY` is the environment variable that enables telemetry in Claude Code when its value is 1. In the troubleshooting guide of Anthropic's `claude-code-monitoring-guide` repository, it is the subject of the first solution listed under "Telemetry Not Working", the case in which metrics do not appear in Prometheus or Grafana after setup. The guide says to verify that telemetry is enabled with this command:

```bash
export CLAUDE_CODE_ENABLE_TELEMETRY=1
```